**I passed `'upload_me.txt'` as `file:` to the Claude Files API in PHP, expecting the SDK to open that path. Why isn't my document's text in the upload?**

The Anthropic PHP SDK doesn't treat that string as a path. When `$client->files->upload()` receives a plain string in `file:`, it uploads the string itself as the file's contents. Your uploaded file therefore holds the characters `upload_me.txt`, and the file on disk was never opened.

To send what is on disk, open it yourself and wrap the handle in a `FileParam`, the SDK's upload wrapper class:

```php
use Anthropic\Core\FileParam;

$file = $client->files->upload(
    file: FileParam::fromResource(fopen('upload_me.txt', 'r'), contentType: 'text/plain'),
);
```

Calling `$client->files` like this, without a beta header, requires SDK 0.43.0 or later.